Two business days is the SEC's deadline for filing Form 4, according to a note in Anthropic's corporate-legal plugin, which adds that companies often set internal targets tighter than that. The plugin therefore asks the user for the company's own Form 4 target. Two related questions ask who keeps track of transactions by §16 filers and whether pre-clearance is required under the insider trading policy, along with who signs off on it. All three appear under §16 reporting in the plugin's cold-start-interview skill.